Gareth runs a research assistant for a town council and sends several planning reports to Claude at once. He has been writing each report's name and a background note into the prompt by hand, and he also wants citations switched on for the reports.

In the Claude Messages API, a `document` content block has optional fields for this. `title` is a string of 1 to 500 characters, `context` is a string of at least 1 character, and `citations` is an object with an optional `enabled` boolean. The block also accepts `cache_control`, which creates a cache control breakpoint.

```json
{
  "type": "document",
  "source": {"type": "url", "url": "https://example.com/parking-study.pdf"},
  "title": "Parking Study",
  "context": "Prepared for the spring council meeting",
  "citations": {"enabled": true},
  "cache_control": {"type": "ephemeral"}
}
```

An empty string is too short for either `title` or `context`, so Gareth omits a field when he has nothing to put in it.